An engineering manager at a logistics startup doubts that written instructions alone will keep an agent from marking work as passed without looking at it. She wants something that blocks the edit. The Claude Code config in Anthropic's repository anthropics/cwc-long-running-agents has the `verify-gate` hook, which denies writes to `test-results.json` until the agent has opened evidence such as a screenshot or console log. The project's CLAUDE.md tells Claude, "Do not try to work around it."

She creates the results file herself, and `RESULTS_FILE` overrides the default name. The README's minimal starting point is:

```json
{ "feature-1": { "passes": false }, "feature-2": { "passes": false } }
```

Two limits apply. Evidence is tracked at the session level, so any screenshot opened unlocks one write. The hooks also parse JSON with `python3` and silently do nothing without it.